A thesis-advising tool keeps one conversation per student for a full semester, and the developer wants older chapter discussions summarized on the server. Her first attempt pastes the same string into both settings of the Python call.

The feature is compaction, a Claude API beta for Fable / Mythos 5/5.1/5.2, Opus 4.6+ and Sonnet 4.6+. It needs two identifiers with different spellings. The beta flag is hyphenated throughout, `compact-2026-01-12`. The edit type has an underscore followed by an unbroken date, `compact_20260112`. Both go on a call in the beta namespace:

```python
response = client.beta.messages.create(
    betas=["compact-2026-01-12"],
    model="claude-opus-5-6",
    max_tokens=16000,
    messages=messages,
    context_management={"edits": [{"type": "compact_20260112"}]},
)
messages.append({"role": "assistant", "content": response.content})
```

Summarizing then begins automatically when input tokens reach the trigger, 150K by default. The last line preserves the returned `compaction` block, which later requests must include.